# How to move from the local-mode HIPAA configuration to the unified HIPAA configuration

These steps are for a Claude Enterprise organization that already has the HIPAA configuration for Claude Code (local mode) and Cowork (local mode). The unified HIPAA configuration is an organization setting under which your Business Associate Agreement (BAA) can also cover four more features: unified Claude (chat and Cowork combined), Claude Code cloud sessions, cloud scheduled tasks, and Remote Control.

**Prepare.** Only four settings turn off, and only if they are on. Record their state and each connector's tool permissions.

| Turns off | Where an Owner restores it (Organization settings) |
|---|---|
| Network egress, unless an Owner accepted its terms (domain list kept) | Capabilities > Code execution |
| Built-in GitHub integration, even with accepted terms | Connectors |
| "Always allow" for connector tools that make changes | Capabilities > Tool approvals |
| Connectors with unaccepted terms (tool permissions become Blocked) | Connectors, one at a time: accept terms, reset permissions |

**Apply.** Pick a quiet time and keep an Owner available.

1. Sign in as the Primary Owner, with a verified email address, and open Organization settings > Data and privacy.
2. Select Apply unified HIPAA configuration, then review the changes and documents.
3. Confirm, which accepts Anthropic's updated BAA. Settings start turning off at once, nothing is restored automatically, and there is no undo.

**Afterward.** Cowork (local mode), the Code tab, code execution, Skills, and Claude in Chrome keep your settings. The move deletes no local work, although existing cleanup on members' computers continues. The four newly covered features start off, and you must wait one hour before turning on any cloud feature. Sessions and scheduled runs started before or just after applying keep running and can keep their earlier network access. Review your network policy before restoring egress or GitHub, since both can open an outbound path from cloud sessions.